A site reliability lead at an online retailer suspects that some alert rules wake her engineers too often. She would like evidence before changing anything, and she also wonders where the figures in the shift handoff come from.

With Anthropic's On-Call Kit (anthropics/oncall-kit, an unmaintained reference implementation), both questions lead to one file, `paging-log.md`. Claude appends an entry to it on every page or no-page decision, and the kit uses that record in two ways. First, it is the tuning data for alert-gardening, the kit's name for rule proposals made after an incident. Second, it is the source for the on-call-health and intake-health numbers in the handoff. Each entry notes the measured values and the paging-table row or exemption that applied, which is the material she can examine when weighing a proposed rule change.